**Code review: adding MCP Tasks to a deployment server**

This change makes a Model Context Protocol server return tasks for its slow deployment tool. A task, in the MCP Tasks extension, is a durable handle that the client follows instead of waiting on a blocked request. The capability block in the `server/discover` response reads:

```jsonc
{
  "jsonrpc": "2.0",
  "id": 1,
  "result": {
    // Other fields...
    "capabilities": {
      "extensions": {
        "io.modelcontextprotocol/tasks": {},
      },
    },
  },
}
```

**Approved: the advertisement.** A server announces Tasks support in exactly this place, under `extensions` in the capabilities returned from `server/discover`.

**Blocking: no check on the caller.** As the author describes it, every deployment call gets a `CreateTaskResult`. The server has to verify first that the client listed `io.modelcontextprotocol/tasks` in its per-request capabilities. A client that did not declare support must never receive a task.

**Blocking: order of operations.** The plan sends the response and records the task afterward. Reverse that, because the task must be durably created before the response goes out. Please also confirm that the response has `resultType: "task"` and a `Task` object with all four items: a unique `taskId`, the initial status, `ttlMs`, and `pollIntervalMs`.

**Change requested: `tasks/update` handling.** The plan returns an error when a client answers the same input request twice. The handler should accept `inputResponses` keyed to outstanding `inputRequests` and acknowledge with an empty result. Responses for keys that are unknown or already satisfied are to be ignored, so the repeated answer should be dropped without an error.